After an afternoon of creating a bucket, an encryption key and several IAM roles, a developer on a museum audio-guide app started a spreadsheet to check each piece by hand. He wants to know whether Anthropic can work with what he built.

The Claude Console has a check for this. In the **Connect storage** dialog for customer-owned storage, part of the Enterprise Frontier Safeguards (EFS) beta, clicking **Test setup** makes Anthropic check the Amazon S3 bucket, its key, and the roles for Sealed Safety Data, the data that the bucket will hold. The result lists anything to fix. Once the bucket passes, it can be selected for each workspace that should use it.

One manual check remains if he created the roles with **Your own tooling**: **Test setup** doesn't read any role's permissions or trust policy, so he compares those with the CloudFormation template himself.